A 30-year build is what a national provider network would still have been at 2,000 contracts a year, according to Curative CEO Fred Turner. The health insurer signed 2,100 contracts in all of 2025, and Anthropic's article of November 10, 2026 says that adding staff alone could not make up the shortfall. By that date the weekly rate had reached 2,000 to 2,400 new contracts, and the running total of 23,000 had been signed with Gwen, Curative's provider-contracting agent on Claude.